**Q: A friend on Claude Team already has the slide and doc templates, but our Enterprise workspace shows nothing. I'm guessing someone has to switch them on for us?**

Your guess is right. Under Anthropic's September 16, 2026 beta release, the Claude Design, Slides, and Docs templates are on by default for the Pro, Max, Ultra, and Team plans, which explains why your friend sees them. Enterprise starts with them off, and they remain off until an Owner turns them on. An Owner enables each template individually, so turning on Slides, for example, does not also turn on Design or Docs. Ask an Owner of your Enterprise organization for the specific templates you need.